Marta, a technical writer, has collected dozens of skills in Claude Code for style checks, glossary lookups and release-note drafts. She wrote paragraph-long summaries for several of them, and she used to hunt up and down the menu to find the one she wanted. After an update, the long summaries looked cut short and the entries appeared in a new order.

Both effects come from Claude Code 2.1.86 (March 27, 2026). That version capped skill descriptions in the `/skills` listing at 250 characters to reduce context usage, and it changed the `/skills` menu to sort alphabetically for easier scanning. Marta can now look for a skill by the first letter of its name. For descriptions, she should put what the skill does within the first 250 characters, because the listing shows no more than that.